**My workout-advice bot uses Claude with web search, and I really don't want it leaning on some random fitness blog. What's the right fix?**

Restrict the search with `allowed_domains`, a field in the schema for Claude's built-in web search tool. It is particularly useful when you want authoritative sources. Listing a government health site such as nih.gov ensures that Claude searches only that trusted domain, instead of random fitness blogs whose information may be unreliable. In Python, following the Claude Academy course "Claude with Google Cloud's Vertex AI":

```python
web_search_schema = {
    "type": "web_search_20250305",
    "name": "web_search",
    "max_uses": 5,
    "allowed_domains": ["nih.gov"]
}
```

With this schema, a search prompted by a question about gaining leg muscle stays within nih.gov.